# Design note: one request builder for named tools and toolsets

Our service assembles the `tools` array for Claude Messages API requests. This note records why the builder treats the memory tool and the toolsets as different shapes.

**The memory tool is a named entry.** Its declaration is:

```json
{"type": "memory_20250818", "name": "memory"}
```

The model calls the tool by the name `memory`, and the same name shows up in `tool_use` blocks in the response, so our dispatcher matches on that string. Five optional fields sit at the top level of the entry: `allowed_callers`, `cache_control`, `defer_loading`, `input_examples` and `strict`. The builder validates `allowed_callers` against the four accepted values, which are `"direct"`, `"code_execution_20250825"`, `"code_execution_20260120"` and `"code_execution_20260521"`.

**Toolsets have a smaller top level.** A toolset is one entry that declares a family of operations called members. For `computer_toolset_20260801`, the entry holds `type`, `configs` and `cache_control` and nothing else. The builder therefore never copies memory's `allowed_callers`, `input_examples` or `strict` onto it. It also strips `display_number` and `enable_zoom`, which are single-tool options and not fields of the toolset entry.

**`defer_loading` lives in two places.** On the memory tool it is an optional boolean on the entry itself. In the browser toolset (`browser_toolset_20260801`) it is a per-member setting inside `configs`, typed as an optional boolean or null, and it defers loading for that member. The API requires that it resolve to one common value across all enabled members of the toolset.

**Decision.** The builder exposes a single deferral switch for the browser toolset and writes that value to every enabled member. Callers cannot defer browser members individually.